**I've got a client review coming up and I usually spend ages gathering numbers beforehand. If I use the Orion plugin for Claude, what would I get back when I ask it to help me prepare?**

You ask for a client update, and the plugin pulls together four kinds of information: performance, holdings, recent activity and relationship history. These arrive organized as a meeting agenda with proposed talking points. The plugin gets its information by connecting Claude to Orion Connect, Orion's portfolio accounting solution, and to Redtail, Orion's CRM. According to Orion, the agenda is grounded in the same data your firm already trusts.